A new loyalty-points feature at an airline needs work from the booking team, the accounts team and the notifications team, each running its own service. The product lead worries that two teams will build the same piece while another piece is missed entirely.

For a change that spans several services and teams, Anthropic's article "The path to an AI-native SDLC: where and how to start" (December 17, 2026) recommends giving the spec one owner. A spec here is the document covering the change's requirements and design. Each team then writes a sub-spec that links to the spec and states that team's responsibility. Before the build starts, the sub-specs are compared for gaps and overlaps. At the airline, one person would own the loyalty spec, and the three sub-specs would be checked against each other before anyone starts building.